**If I archive a Managed Agents environment from Java, won't that kill the sessions running in it? A teammate says archive is basically a shutdown.**

Your teammate has it wrong. In Claude Managed Agents (beta), archiving turns the environment read-only, and the sessions that already use it carry on. The call in the Anthropic Java SDK takes the environment's ID:

```java
client.beta().environments().archive(environment.id());
```

Archiving is a different operation from `client.beta().environments().delete(environment.id())`. Deletion is allowed only when no session references the environment, whereas archiving is compatible with existing sessions: they continue, and the environment itself can no longer be changed. So an environment with live work in it can be archived without waiting for that work to finish.